Nadia's team merges dozens of small front-end changes a day, and she wants the automated risk question to stop after five minutes or five dollars. In Claude Approvals (public beta for Team and Enterprise plans), a custom classifier's `def.yml` takes a `budget` with `time`, `cost`, or both:

```yaml
budget: { time: 300, cost: 5 }
```

The `time` value is in whole seconds, with a default of `600` and a maximum of `3600`. The `cost` value is in whole US dollars, and both its default and its maximum are `10`. A run that reaches either limit stops, and a rule's condition then reads `incomplete`. If Nadia asks for more than the maximum, say `time: 7200`, the run gets the maximum and Approvals warns her.